At a hotel-review summarizer, an admin finally sees the button for asking for more Claude capacity, fills in the form, and gets an error on sending. Yesterday the page showed only **Contact sales**, with no message at all.

Both symptoms point to IAM. On Claude Platform on AWS, **Request higher limits** goes through the AWS gateway, so the Claude Console Admin role alone isn't sufficient. The IAM principal used to sign in needs two actions:

- `aws-external-anthropic:ListAccountRateLimitIncreaseRequests` shows the button. Without it, **Contact sales** appears silently.
- `aws-external-anthropic:CreateAccountRateLimitIncreaseRequest` sends the request. Without it, sending fails with an error.

Both are account-scoped and must be allowed with `"Resource": "*"`. The same symptoms also appear, even with both actions, for organizations with HIPAA readiness, Zero Data Retention, or customer-managed encryption keys.